**From one reply to a back-and-forth chat: what are the steps?**

*First project with Claude. My single Messages API request works. What exactly do I do to send a follow-up question?*

Since the Messages API is stateless by default, you extend `messages` yourself and send all of it again:

1. Take the `content` from the response.
2. Add it, unmodified, as a message whose role is `assistant`.
3. Add the follow-up as a `user` message and make the next request.

If Claude answered "Hello!", the second request's `messages` looks like this:

```json
[
  {"role": "user", "content": "Hello, Claude"},
  {"role": "assistant", "content": [{"type": "text", "text": "Hello!"}]},
  {"role": "user", "content": "Can you describe LLMs to me?"}
]
```

Repeat for each turn. Leave `content` alone in step 2, because it can hold `thinking` and `tool_use` blocks, which have to be returned as received during tool use.